Claude Tag's Notion connector authenticates with a credential that belongs to Claude, not with any person's credential. That credential is the secret of an internal integration created in Notion, entered in the connect form field named "Claude's integration secret". Claude's reach in Notion is set by which pages or databases have been shared with that integration.